EU participants or EU sites bring General Data Protection Regulation (GDPR) terms into a trial protocol. Participants can access their data, have it rectified or erased (the right to be forgotten), port it, and restrict its processing. Sponsor and sites enter a Data Processing Agreement, processing rests on consent and on regulatory legal obligations, and a Data Protection Officer is named where one is required. Retention has to be stated, with ICH-GCP cited for at least 2 years after last approval unless regulations demand longer. Anthropic's clinical-trial-protocol skill, in the anthropics/healthcare GitHub repository, puts these items in subsection 10.3.